**I'm sharing my screen with audio in the Zoom Video SDK for Web. To silence the shared sound for a minute, I have to stop the share and restart it without audio, right?**

No, the shared audio has its own mute controls. On the media stream from `client.getMediaStream()`, `muteShareAudio()` silences the audio that goes out with the screen share and `unmuteShareAudio()` brings it back. Both are awaited. To find out where things stand, `getShareAudioStatus()` returns the status of the screen-share audio, and it is called without `await`.

```javascript
const audioStatus = stream.getShareAudioStatus();
console.log('Share audio:', audioStatus);

await stream.muteShareAudio();   // Mute
await stream.unmuteShareAudio(); // Unmute
```

These three calls appear together in the partner-built Zoom plugin's screen-share guide for the Video SDK for Web.